A language-tutoring app written in Java serves many learners, and its developer wants each Claude request tied to a record on the platform for the person it serves. He needs to create those records, look them up later and attach one to a call.

User profiles in the Claude API Java SDK cover this, and they are non-beta. Three methods manage them: `client.userProfiles().create(...)` makes a profile, `client.userProfiles().retrieve(id)` fetches one by its id, and `client.userProfiles().list()` lists them.

Creating a profile returns a profile id. The tutoring app passes that id on the builder for `MessageCreateParams`:

```java
.userProfileId(id)
```

Because the feature is non-beta, the right `MessageCreateParams` is the one in `com.anthropic.models.messages`, and the message is sent through `client.messages()`.